Picture a Claude Messages API request with two `search_result` blocks in the opening user message and three more in a later `tool_result`. In order of appearance they occupy positions 0, 1, 2, 3 and 4, so the first tool-returned block sits at position 2. Where a block came from has no effect on the numbering, which is 0-based and spans every message and tool result in the request. That position is the integer reported as `search_result_index` in each `search_result_location` citation, which is how an application finds the original result.